A sub-component of a laboratory instrument, such as a probe or pod, is described by four values in the Allotrope Simple Model (ASM), a JSON standard for instrument data. Its own serial goes in `equipment serial number` and its vendor in `product manufacturer`. A logical label like "Pod1", rather than the serial, belongs in `device identifier`, and a standardized type like "liquid handler probe head" belongs in `device type`. The schema overview of the instrument-data-to-allotrope skill (Anthropic's bio-research plugin) places these entries in the `device document` array.